**`MessageBatchSucceededResult`**

`MessageBatchSucceededResult` is the form that a Claude API Message Batch `result` takes when a request was processed successfully. Its `type` is `"succeeded"`, and its `message` field holds the output as a `Message` object. On a line of the `.jsonl` results file, the output is therefore reached through `result` and then `message`.